**Hardware, files and phone calls in a Zoom Video SDK app on Windows**

A multi-camera stream whose status changes hands a Windows Zoom Video SDK app an `IZoomVideoSDKRawDataPipe*` through `onMultiCameraStreamStatusChanged`. CRC device status goes to `onCallCRCDeviceStatusChanged`. Phone invite status reaches `onInviteByPhoneStatus`, and a callout user who joins reaches `onCalloutJoinSuccess`. Outgoing and incoming files are tracked by `onSendFileStatus` and `onReceiveFileStatus`. Volume, audio device status, mic tests, audio device selection and the camera list each have an `IZoomVideoSDKDelegate` device method:

```cpp
void onMicSpeakerVolumeChanged(unsigned int micVolume,
                               unsigned int speakerVolume) override {}
void onAudioDeviceStatusChanged(ZoomVideoSDKAudioDeviceType type,
                                ZoomVideoSDKAudioDeviceStatus status) override {}
void onTestMicStatusChanged(ZoomVideoSDK_TESTMIC_STATUS status) override {}
void onSelectedAudioDeviceChanged() override {}
void onCameraListChanged() override {}
```